A freelance backend developer on Linux gets the card "Claude's SSH sign-in helper isn't working on this computer" while opening a remote session in Claude Desktop. Under **View details**, the `What failed:` line reads `its test run timed out`.

The helper is the program that presents the OpenSSH client's prompts. Five messages share one procedure: `its test run failed`, `its test run timed out`, `its test run sent no answer`, `its test run could not be started`, and, on Windows, `it failed while starting up`.

She tries again first. If the card comes back, she quits and reopens Claude Desktop. If neither step helps, she reinstalls the app, which is the last step on macOS or Linux. A Windows user updates the app at that point and doesn't uninstall or reset the MSIX package, since that can delete data kept in it.